**Startup Builds: Getting Started with Loops: A Briefing**

"Startup Builds: Getting Started with Loops" is an Anthropic webinar about loops in Claude Code. It is listed on claude.com as available on demand. The featured speaker is Mark Nowicki, who works on Anthropic's Applied AI team, and the event description presents it as a live session in which a working loop gets built.

The session starts from Anthropic's statement that Claude Code has four loop patterns. Nowicki's plan is to run through all four types, showing how each one works and what each is used for, so that a viewer can tell which pattern to reach for based on the job in front of them.

After that survey, the webinar turns to construction. It teaches how to build a loop that finishes, and it names three practices for doing so: define what done means, set a budget, and add a checkpoint. It also covers the opposite case, fixing a loop that won't stop.

Viewers are promised something to take away as well. According to the webinar's description, attendees leave with runnable loop recipes that they can rerun on their own codebase the next day.